**Q: What is Emergent? I saw it listed as a Claude customer and have no idea what it makes.**

Emergent is an AI platform whose aim is to make building software as simple as having a conversation. The company builds autonomous coding agents with Claude, meaning AI systems that carry out development work on their own. These agents run in cloud-based development environments. According to Anthropic's case study on Emergent, the agents write code, manage databases, handle deployment and debug issues in those environments without human intervention. The company set out to remove coding as a barrier to creating software.